**Q: Our company runs Claude Desktop through an outside cloud provider. Did I hear right that we can make slide decks now?**

Yes, in beta. On November 19, 2026, Anthropic's Claude changelog announced Design and Slides in beta on Claude Desktop with a third-party provider. Organizations that run Claude Desktop through such a provider can ask Claude for a design or a slide deck and then edit what it produces. The version matters: the beta covers Claude Desktop version 4.16336.0 or later, so check which release your organization has installed before trying it. Design and Slides are also off by default, which means an admin has to turn them on for your organization first.